# Troubleshooting: Get Agent (Amazon Bedrock) returns a newer version of the agent than expected

**Applies to:** the beta Claude API endpoint `GET /anthropic/v1/agents/{agent_id}`, which retrieves one Managed Agents agent on Amazon Bedrock.

**Symptom:** The request succeeds and returns a `BetaManagedAgentsBedrockAgent` object, the type that represents a Managed Agents `agent` on Amazon Bedrock. Its `version` field, however, is higher than the version you meant to inspect.

**Cause:** The request did not name a version. The basic curl call has no query string:

```bash
curl https://bedrock.$AWS_REGION.amazonaws.com/anthropic/v1/agents/$AGENT_ID \
    -H 'anthropic-version: 2026-10-21' \
    -H 'anthropic-beta: managed-agents-2026-04-01' \
    --aws-sigv4 "aws:amz:$AWS_REGION:bedrock" \
    --user "$AWS_ACCESS_KEY_ID:$AWS_SECRET_ACCESS_KEY" \
    -H "x-amz-security-token: $AWS_SESSION_TOKEN"
```

When the optional `version` query parameter is omitted, as it is here, the endpoint returns the most recent version of the agent. The `anthropic-version` header in the command is a separate input, and the agent version is selected by the query parameter.

**Fix:** Append `version` to the URL and keep the other options unchanged. For version 2 of the agent, the first line becomes:

```bash
curl "https://bedrock.$AWS_REGION.amazonaws.com/anthropic/v1/agents/$AGENT_ID?version=2" \
```

**Limits on the value:** `version` is a number in int32 format. If you specify it, it must be at least 1, so 0 and negative numbers are not valid ways to ask for the latest agent. To go back to the most recent version, remove the parameter from the URL.

**Check:** Compare the `version` field in the returned object with the number you requested.